**How do I tell which developer a Claude Code usage row belongs to? I assumed there'd be a user ID.**

The Claude Code Usage Report (beta endpoint `GET /v1/organizations/usage_report/claude_code`) identifies people by email address. Every record has an `actor` object describing who performed the Claude Code actions, and for a human user it looks like this:

```json
"actor": {
  "email_address": "user@example.com",
  "type": "user_actor"
}
```

For a user, `type` is always `"user_actor"`, and the only other field in that shape is `email_address`. Check `type` before you read the email, because an actor can also be an API key. In that case `type` is `"api_actor"` and the object carries `api_key_name` instead of an email address.